# Questions and answers: tenant administrators in Claude for Government

**What does a tenant administrator manage?**
The tenant. In Claude for Government, that is the top level of the hierarchy and stands for the agency's deployment as a whole. The people who manage it form a short list.

**Does owning an organization make someone a tenant administrator?**
No. An organization is a group of users who share a pool of seats and a set of policies, and the role that a person holds inside one is a separate matter from being a tenant administrator.

**Who connects the agency's sign-in system?**
A tenant administrator does, using the **Identity and access** page. Single sign-on is connected there, and directory provisioning (SCIM) can be added there as an option.

**Who decides how many seats each organization receives?**
Tenant administrators. Seats are held in a billing account along with the agency's credits, and tenant administrators divide each account's seat pool among the organizations funded by that account.

**Can a tenant administrator control how much one organization spends from a shared balance?**
Yes. Per-organization spend caps, which tenant administrators can set, govern how much any single organization draws from a balance that it shares with others.

**Which portal views are open to a tenant administrator?**
All three. The Tenant view is for tenant administrators only, the Organization admin view is open to them and to organization owners, and the Account view is open to everyone. The link in the page footer switches between views.